The Claude Max, Ultra, and Team plans come with monthly API credits for the Anthropic API. A subscriber claims these credits by linking a Claude Console organization to the plan. API use is otherwise billed apart from a Claude plan, which is why the Claude Console can ask even a paying Claude user to add credit.